A product designer is mocking up a Windows app for remote music lessons. She wants a dark background, a custom toolbar and a large view of whoever is speaking, and she needs to know which of these the engineers can deliver if Zoom draws the video.

According to the Meeting SDK (Windows) skill in the partner-built Zoom plugin (anthropics/knowledge-work-plugins), the SDK-rendered custom UI, built on `ICustomizedVideoContainer`, leaves all of these to the developer. The developer controls window creation, sizing and positioning, which participants are visible and where (`SetPos`), active speaker versus gallery layout, the app's own buttons and toolbar, and the background color (`SetBkColor`).

The SDK keeps the actual video decoding and rendering, the D3D (Direct3D) pipeline, frame timing, and video quality and resolution scaling. Her mockup can arrange and surround the video freely, while the pixels inside each video element come from the SDK.